Combining Model Context Protocol (MCP) servers with skills allows Claude to act more like a domain specialist, Anthropic said in its April 22, 2026 post "Building agents that reach production systems with MCP." Each part has its own job. MCP servers supply the tools from external systems, and skills, which carry procedural knowledge about using those tools, let Claude orchestrate workflows end to end.